A new Visium sample can be mapped onto a resolVI spatial model (`scvi.external.RESOLVI`) that was already trained on other data. In the Bio-Research plugin's scvi-tools skill, from anthropics/knowledge-work-plugins, the order is: read the sample with scanpy, store a copy of `X` as the "counts" layer, prepare the data against the existing model, then load it to get `query_model`. The two methods are `prepare_query_anndata` and `load_query_data`, each given `reference_model=model`, and the skill names the procedure query mapping.

```python
import scanpy as sc

query_adata = sc.read_visium("new_sample/")
query_adata.layers["counts"] = query_adata.X.copy()
model.prepare_query_anndata(query_adata, reference_model=model)
query_model = model.load_query_data(query_adata, reference_model=model)
```